To send an assistant turn back to the Anthropic Messages API with any thinking block and its `signature` intact, the Rust MCP (Model Context Protocol) client from the 2026-07-28 tutorial avoids typed content blocks and stores raw JSON as `Vec<Value>`, where `Value` is `serde_json::Value`. The vector is paired with a `&'static str` role, either `"user"` or `"assistant"`, in a struct called `Message`, which has a constructor for each role. The assistant one looks like this:

```rust
fn assistant(content: Vec<Value>) -> Self {
    Message {
        role: "assistant",
        content,
    }
}
```